**Q: My understanding is that the Pre-Deploy part of `/deploy-checklist` only confirms that tests pass and code is reviewed. Right?**

It covers more than that. In the Engineering plugin from Anthropic's knowledge-work-plugins repository, the template's Pre-Deploy list has seven items, and tests and review are just the first two:

```markdown
### Pre-Deploy
- [ ] All tests passing in CI
- [ ] Code reviewed and approved
- [ ] No known critical bugs in release
- [ ] Database migrations tested (if applicable)
- [ ] Feature flags configured (if applicable)
- [ ] Rollback plan documented
- [ ] On-call team notified
```

The migration and feature flag items count only when the release involves them. The other five carry no such condition, including the documented rollback plan and the notice to the on-call team.